Developers who want to inspect the code before adopting it, or start from a sample that runs, can get both from one GitHub repository: https://github.com/anthropics/ClaudeForFoundationModels. The code lets Swift apps on iOS 27, macOS 27, visionOS 27 and watchOS 27 (all in beta) use Claude through Apple's Foundation Models framework, and Apache 2.0 is the license that covers it. The package is called `ClaudeForFoundationModels`, or Claude for Foundation Models, and is itself in beta.